**Briefing: the Upbound plugin in the Claude marketplace**

Upbound is a plugin listed in the Claude marketplace at claude.com/marketplace/plugins/upbound. Its listing summarizes it in one line: "Skills for working with the Upbound Platform: control planes, spaces, realms, packages, and fleet-wide resource queries." The page offers an "Add to Claude" link for the plugin.

*What the plugin contains.* Under the heading "What's included," the listing shows an item named `upbound-hub`, which is labeled as a skill. Its stated job has two parts: to query Upbound Hub and to mutate it. The skill therefore covers changes to Upbound Hub as well as lookups.

*What the skill works against.* The description of `upbound-hub` calls Upbound Hub "the central API for an Upbound Platform deployment." According to that description, the Hub gives one cross-fleet view, and the things visible in that view include:

- control planes
- spaces
- realms
- types
- packages
- resources
- identity providers

*How the pieces fit.* The plugin's summary promises fleet-wide resource queries, and the skill's description points to an API whose view spans the fleet and includes resources. Control planes, spaces, realms and packages are named in both places, first as areas that the Upbound plugin covers and then as things that Upbound Hub shows in a single view.